# Reading one cache miss, field by field

A developer on the Claude API sent a follow-up request with cache diagnostics enabled, passing the prior response's `id` as `diagnostics.previous_message_id`. Cache diagnostics compares the two requests and explains why a prompt cache read may have failed. This message came back:

```json
{
  "id": "msg_01Xyz...",
  "type": "message",
  "role": "assistant",
  "content": [{ "type": "text", "text": "..." }],
  "usage": {
    "input_tokens": 42,
    "cache_read_input_tokens": 0,
    "cache_creation_input_tokens": 41850,
    "output_tokens": 210
  },
  "diagnostics": {
    "cache_miss_reason": {
      "type": "system_changed",
      "cache_missed_input_tokens": 41850
    }
  }
}
```

**Placement.** `diagnostics` sits at the top level of the message as a sibling of `usage`. The usage numbers show that nothing was read from cache while 41850 tokens were written to it.

**`type`.** This field discriminates the `cache_miss_reason` union, whose six members are `model_changed`, `system_changed`, `tools_changed`, `messages_changed`, `previous_message_not_found` and `unavailable`. Here, `system_changed` says that the `system` parameter is not what the previous request sent. Look for a timestamp, request ID or similar per-request value interpolated into the prompt. The repair is a byte-stable constant for `system`, with the variable value placed in the `user` message about to go out.

**`cache_missed_input_tokens`.** All four `*_changed` types carry this integer. It estimates the input tokens located after the point of divergence, which indicates how much cacheable prefix was lost. The estimate comes from byte lengths measured before tokenization, so it conveys scale and should not be billed against. It may disagree with `usage.input_tokens` and is occasionally larger.

**What is absent.** The response names only the earliest divergence. Further differences may be hidden behind the system prompt change, so repair this one first and check the result again.